An administrator of SSH hosts who finds helper version `e7672c0ae0f00f48e6a334d0647132f6490a5f6c` can match it to two consecutive Claude Desktop releases from November 2026. Both used launcher contract 1 (sessions) and launcher contract 2 (plugin commands). The bundled Claude Code version tells them apart: 2.1.328 came with v6.28899.2 on 2026-11-19, and 2.1.330 came with v6.28899.6 on 2026-11-20. The SSH helper did not change between those two Claude Desktop versions.